Can a principal on Claude Platform on AWS be allowed to write memories into a Claude Managed Agents memory store by an action that excludes deleting them? The route mapping has no such action. Writing uses `POST /v1/memory_stores/{id}/memories` and `POST /v1/memory_stores/{id}/memories/{id}`. The IAM action for those routes also authorizes `DELETE /v1/memory_stores/{id}/memories/{id}`, redaction of a memory version through `POST /v1/memory_stores/{id}/memory_versions/{id}/redact`, and `POST /v1/memory_stores/{id}` on the store itself. Writing, deleting and redacting all arrive with `UpdateMemoryStore`.